The owner of a small consulting agency checks on her clients by hand every Monday, looking for signs that something needs attention and then doing the same follow-up steps. Some weeks she is travelling and the check doesn't happen. She wants the watching and the follow-up to continue without her starting them each time.

The Cora plugin for Claude includes automation for this kind of routine. After describing how users can query customer data and take actions, Cora's Claude Marketplace listing adds: "Then automate it. Build and schedule Cora agents that watch for signals and run the work themselves." For her there are two steps: build a Cora agent, then schedule it. According to the listing, such agents do two jobs, watching for signals and running the work, so both halves of her Monday routine are covered.